**Giving Claude a role or goal in a batch request**

Context and instructions for Claude, such as a role to take on or a goal to pursue, are provided through a system prompt. In a Claude API beta Message Batch, each request can carry its own, written as a single string or as an array of text blocks. It goes in the optional `system` parameter, placed directly in `params` alongside `messages`.